Data engineer Leila copied a tip from a TypeScript colleague for keeping on-disk settings away from her Python agent, adjusted the spelling, and saw no change: instructions from a CLAUDE.md file still came through.

In the Python Claude Agent SDK, the equivalent of TypeScript's `settingSources: []` is `setting_sources=[]`, which runs the agent isolated from filesystem settings:

```python
import asyncio
from claude_agent_sdk import query, ClaudeAgentOptions


async def main():
    async for message in query(
        prompt="Hello",
        options=ClaudeAgentOptions(setting_sources=[]),
    ):
        print(message)


asyncio.run(main())
```

Her code was right, but her project pinned `claude-agent-sdk` at 0.1.59. Python SDK 0.1.59 and earlier treated an empty list the same as omitting the option, which loads user, project, and local settings. Leila upgrades to a later version before relying on the empty list. She also notes that some inputs are read even when the list is empty.